Clearing a PowerPoint template of its existing slides comes before adding any new ones. Once `assets/template.pptx` is loaded into `prs`, a python-pptx loop reads the first slide's `rId`, passes it to `prs.part.drop_rel`, and deletes the first entry of `_sldIdLst` until none remain.

```python
while len(prs.slides) > 0:
    rId = prs.slides._sldIdLst[0].rId
    prs.part.drop_rel(rId)
    del prs.slides._sldIdLst[0]

slide = prs.slides.add_slide(prs.slide_layouts[LAYOUT_IDX])
```

The last line adds a slide from the layout at index `LAYOUT_IDX`. Claude receives these instructions in the SKILL.md written by ppt-template-creator, from Anthropic's anthropics/financial-services GitHub repository.